The CLAUDE.md Management plugin had an install count of 287,247 on its Claude marketplace listing, found at claude.com/marketplace/plugins/claude-md-management. The plugin that reached this figure provides tools to maintain and improve CLAUDE.md files, which it does by auditing their quality, capturing session learnings and keeping project memory current.